Updating a project plan and sharing content with a team are two example uses offered on the Claude marketplace for working with documents through Claude. In both cases, the stated method is that the user simply describes what is needed. These examples and that method come from the marketplace listing for Zoom Canvas, which covers connecting Zoom Canvas to Claude.